**We're refactoring our Claude API config to spell out defaults explicitly, and QA toggles `display` constantly. I was told any edit to thinking settings wipes the prompt cache. True?**

That's too broad, and both of your edits are safe. Setting a value to what is already its default counts the same as making no change, so tools, system prompt and messages stay cached. Switching the thinking `display` value between requests also keeps all three.

The warning you heard applies to other settings. A changed `thinking.type` or `budget_tokens` misses on messages and can miss on tools and system prompt depending on the model, and a changed top-level effort can cause misses too. During the refactor, check that each explicit value really matches the default you were getting.